Each time a user finishes a mod, a video-game modding helper reaches a natural break. Its developer wants to collapse everything said so far at exactly that moment and begin the next mod with a short history.

Compaction on demand, a beta feature of the Claude API, leaves the timing to the application. Compaction means that Claude writes a summary on the server to replace older turns. The loop has two steps:

1. When the mod is finished, send a request with the `compact-2026-09-04` beta header and the top-level `compaction` parameter.
2. Take the block that comes back and put it first in `messages`, in place of the messages it summarizes.

The swap is the application's job, so the summarized messages are no longer sent on later requests. One restriction applies: compaction on demand is not available with message threads.